Two tools, Cortex Agents and Cortex Search, are named for the server that lets Claude users retrieve data from a Snowflake account. Of the pair, Cortex Agents is also mentioned in the product description as something the server supports. Both names come from the Claude marketplace entry titled "Snowflake," which presents the Snowflake MCP server on claude.com.